A product manager at a parcel-locker company asks whether the coding agent's habit of opening one file per turn explains a wrong patch it produced last week. The agent runs on Claude Fable 5.1 with a shell and an editor, and the manager hopes that making it ask for several files together will raise the pass rate.

That isn't what the change buys. When Claude Fable 5.1 issues independent tool calls one turn at a time, the quality of its answer doesn't suffer. The cost lies elsewhere: every additional turn consumes tokens, adds a round trip and takes wall-clock time. Nudging the model to batch independent calls is therefore an efficiency measure for speed and spend. The team can add the nudge to shorten sessions, but it should look for the cause of the bad patch somewhere else.